A managing attorney complains that his firm's software tells him precisely how much work is outstanding yet does none of it. Anthropic's case study on Eve Legal, an AI-native platform for plaintiff law firms, makes the same observation: software previously built for the industry typically focused on tracking the labor instead of taking it on. Jay Madheswaran, Eve's CEO and Co-Founder, said the company was started to take on the heavy manual labor that the legal profession entails. "We went all-in on AI from the start," he said. He rejected the question of how an attorney can work with AI to do a task. On Eve, he said, attorneys ask, "What work do I need to approve that Eve has already done for me?" The attorney's part in that model is approving finished work.